**Every edit asks: checking for links**

More frequent questions about edits, together with sandboxed commands that can write to fewer folders, were part of Claude Code 2.1.326, released on November 16, 2026. When the questions come on every single edit, look for a link to a network path or to a path that can't be read, and remove it. The place to check, and where those edits happen, is the session's mods folder.